**`fallback_message` in `usage.iterations`**

An entry of `type: "fallback_message"` in `usage.iterations` is the served-by signal for refusal fallbacks, the beta `fallbacks` parameter of the Claude Messages API. It also covers sticky turns, which carry no `fallback` content block. Pair it with a check that `stop_reason` is not `"refusal"`, because the fallback model can refuse too. The script expects the JSON in `response`.

```bash
if [ "$(echo "$response" | jq -r '.stop_reason')" != "refusal" ] && \
   echo "$response" | jq -e '[.usage.iterations[]? | select(.type == "fallback_message")] | length > 0' > /dev/null; then
  echo "fallback model served this turn"
fi
```